**Extracting an Agent Skill from a hands-on task**

Extraction from a hands-on task is a method for creating an Agent Skill out of real work. It has two stages. First, the author completes an actual task in conversation with an agent, supplying context, corrections and preferences as the work proceeds. Second, the author identifies the pattern in that conversation that can be reused and writes it up as a skill.